**Q: "Prompt with intent" in Anthropic's Excel/PowerPoint webinar. Meaning what?**

The phrase comes from Anthropic's on-demand webinar "Best Practices: Claude for Excel and Claude for PowerPoint," where it names the move from basic requests to more deliberate techniques. Anthropic lists three things these techniques let a user do. The first is to target specific slides or cells. The second is to chain edits, one after another, without losing context. The third is to get outputs that match the standards and voice of the user's organization. Prompting with intent is one of four topics in the webinar, alongside file setup, working across Excel and PowerPoint, and connecting Claude to other tools.